An engineer whose lead asks how much time promoting Claude Code will take can answer in minutes per week. Public questions in a shared channel are the largest regular item at about 20 minutes. Posting prompts and wins takes about 15, and opening the weekly show-and-tell thread takes about 5. Pairing or walkthroughs are optional and range from 0 to 30 minutes. None of this is supposed to spill outside an ordinary working week. The figures are the time budget given in the Claude Code champion kit.